# Worked example: coordinates for a two-arrow swap in tres-tx-story

The `tres-tx-story` skill, part of the TRES Finance plugin for Claude Code, renders a blockchain transaction as an SVG with viewBox width 640. This example computes the layout for a swap with one outflow (wallet to contract) and one inflow (contract to wallet).

**Centre line.** With N non-gas arrows, `node_centre_y` is 50 + (N × 34) / 2. For N = 2 the result is 84.

**Nodes.** The skill fixes these positions and says not to change them. Both wallet circles have radius 46 and cy=84, the left at cx=90 and the right at cx=550. The contract rectangle is 160 wide and 110 high with rx=12, placed at x=248 and y = 84 − 55 = 29.

**Arrows.** The first row is at `node_centre_y` − ((N−1) × 34) / 2 = 67, and the second is 34 lower at 101. The outflow spans x=136 to x=246 and the inflow spans x=410 to x=504. Those endpoints derive from the node edges, and the skill bars adjusting them so that labels stay in the open gap.

**Labels.** A label sits 12px above its arrow at the midpoint x, which is 191 for outflows and 457 for inflows. The two labels therefore have y values of 55 and 89, which meets the rule against sharing a y coordinate. Both use `text-anchor="middle"` (never `"start"` near a node edge), 10.5px and weight 500.

**Gas.** This arrow is vertical at x=90 and begins 2px under the left circle: y1 = 84 + 46 + 2 = 132. It is 55px long, so y2 = 187. Its label goes right of the line at x=98, y = (132 + 187) / 2 = 159.5, with `text-anchor="start"`. A small "network fee" pill is centred at x=90 beneath the tip.